Before approving an assistant that will act on employees' accounts overnight, an IT manager named Priya asks her team which part of the design deserves the closest review.

Anthropic's guide "Building always-on agents" answers plainly: "Permissions are where always-on agents carry the most risk." A run, one period of the agent's work, holds the user's access and by design operates unattended. For each tool call, the agent needs to decide whether to proceed on its own, block it, or wait for approval.

The guide names three components, the same ones other agents use. A credential store keeps passwords and access tokens outside the agent's environment, behind a proxy. Auto mode, as in Claude Code, uses classifiers to review higher-risk actions. Deferred tool calls pause an action until the user gives approval or more input. Priya's review should cover all three.